Does a domain list written for search also govern what the agent fetches? In Claude Managed Agents it does not, because domain filters are set per tool. An allow-list of `["docs.example.com", "arxiv.org"]` on the search tool leaves the fetch tool to follow its own list, which might be a block-list of `["ads.example.com"]`. A developer who wants both tools filtered writes a list on each one: `allowed_domains` or `blocked_domains` on the `web_search` entry, and again `allowed_domains` or `blocked_domains` on the `web_fetch` entry, both within `configs` of `agent_toolset_20260401`.